The intake interview for `/ip-legal:matter-workspace new <slug>`, part of the ip-legal plugin in Anthropic's claude-for-legal repository, covers seven items. They are the client, the counterparty, the matter type, the confidentiality level, key facts in 2–5 sentences, matter-specific overrides to the practice posture, and related matters given by their slugs (short matter names). The counterparty may be multiple parties, or it may be an "unknown third-party infringer" for watch-triggered matters.